**I want a single dashboard of plugins across all our linked Claude organizations. I made a `read:plugins` key and expected it to cover them all. What am I missing?**

You need a different scope. On the Claude Enterprise Plugins API, keys with `read:plugins` or `write:plugins` read and write only the organization where they were created, even when that organization is linked with others under one parent.

For a cross-organization dashboard, use a key with `read:org_audit` or `read:compliance_org_data` that was created for all linked organizations. Such a key can read any linked organization that has access to the Plugins API. You select the organization on each `GET` request with the `organization_id` query parameter. Both scopes exclude writes, and `read:compliance_org_data` grants plugin reads only while the Compliance API is on.